**I want my report to use the same labels as the Security posture page. Can I copy `rating` from the Compliance API response straight across?**

Not for two kinds of control.

An entry with `status` `attestation_not_enabled` (nobody can attest to it) is rated `not_attested` in the response, whereas the page calls it Descriptive. You can relabel that one from its `status`.

An automatic control whose check fails while a Completed attestation is in effect appears as Passed on the page but is rated `failed` in the response, with `attestation` set to `null`. This case can push your `failed` count above the page's and your `passed` count below it. The response's `failed` rating also covers controls attested as Failed (`control_failed`).